Jaime DeLanghe, Slack's Chief Product Officer, joined Slack in 2017 to work on search and machine learning. Her mission was to turn workplace conversation into institutional knowledge. According to Anthropic's article on Slack's human-agent teams, she has believed from the start that reaching this goal requires people to work in the open, with conversations, decisions and work in progress kept in channels that anyone at the company can read and search.